**Session IDs and caller identity in MCP servers**

Proof of a caller's identity never comes from a session ID. That warning applies to any Model Context Protocol (MCP) server that supports revision 2026-07-28 and still accepts clients on older revisions. Sessions don't exist in 2026-07-28 itself, so a server limited to that revision has a simpler rule, which is to disregard the `Mcp-Session-Id` header.